How much, and in what money: a spending cap on a session in the Claude Managed Agents beta answers both questions. The money is US dollars, the one currency supported at present, written `USD` in the `currency` field. The quantity goes in `amount`, counted in cents. Both fields belong to one object, `max_list_cost` (spelled `maxListCost` in the Java and PHP SDKs and `MaxListCost` in C# and Go). That object is paired with a `type` fixed at `limit`, and together they form the session's `budget`.